**No mismatch setting on my Message Batches items. Edited history. Are the stale thinking blocks always stripped?**

No, that isn't guaranteed. When a Message Batches item leaves `prefix_mismatch_behavior` unset, the API drops thinking blocks that fail the prefix check, meaning blocks whose preceding content changed after Claude produced them. The exception is that some models can let those invalid blocks through instead. In neither case does the item get the 400 error "The block is bound to a different conversation."

So unset means "dropped, or on some models allowed," and code shouldn't rely on one outcome across all models. To state the behavior yourself, put `block_binding` in the item's `params.thinking`. The value `"drop_block"` drops invalid blocks, and `"error"` makes the item resolve as `errored`.